A nightly script at a board-game publisher copies its rules-helper chatbot's conversations into a company bucket, and the developer who maintains it wonders whether Claude's side could keep workspace data in the company's cloud account directly. Customer-owned storage does that. It is part of Enterprise Frontier Safeguards (EFS), and it holds a workspace's data in a bucket in the customer's own cloud account in place of Anthropic-managed storage. The bucket can be in Amazon S3 or Google Cloud Storage. The developer creates it along with an encryption key and the permissions that let Anthropic in. EFS is in beta, and it is offered under the customer's agreement with Anthropic, such as the Internal use only terms, the Commercial Terms of Service, and the Service Specific Terms.